"How do I switch on automatic summarizing, and how long can a chat get before it happens?" asks a developer whose genealogy research assistant accumulates pages of pasted family records through the Messages API.

In the Messages API, that behavior is threshold compaction, a beta feature, and it is opt-in: nothing is summarized unless the request asks for it. To ask, add the `compact_20260112` strategy to `context_management.edits`. With no trigger configured, compaction starts at 150,000 input tokens.

```python
response = client.beta.messages.create(
    betas=["compact-2026-01-12"],
    model="claude-opus-5-6",
    max_tokens=16000,
    messages=messages,
    context_management={"edits": [{"type": "compact_20260112"}]},
)
```

This Python request targets Claude Opus 5.6 and uses the default threshold. A family-history chat sitting at 90,000 input tokens is answered without a summary, while one that reaches 150,000 gets its older context summarized during the request.